**Worked example: blocking and unblocking a connector with the Claude Admin API**

Consider an admin at a company on a Claude Enterprise plan who wants to block one connector through the API and lift the block later. The example follows the beta that Anthropic announced in the Claude changelog on December 9, 2026, which lets Enterprise admins list their organization's connectors and manage connector requests with the Admin API.

First comes eligibility. The beta is for Enterprise plans and leaves out HIPAA organizations. This company is on Enterprise and is not a HIPAA organization, so it falls within the beta.

Next, the admin lists the organization's connectors to find the one in question. Listing is a read, and it works with any one of three scopes, meaning named API permissions: `read:connectors`, `read:org_audit`, or `read:compliance_org_data`. The admin uses `read:connectors`.

Setting the block is a different kind of call, since it changes something. Writes on the connector endpoints need `write:connector_requests`, so the admin makes this call with that scope. Some time later the admin decides to lift the block. The same endpoints support removing blocks as well as setting them, and the removal is again a write.

Two changes have now been made through the API: one block set and one block removed. Both are recorded on the compliance activity feed, which receives every change made through the API's connector endpoints.